**Q: I'm sending Claude two charts to compare. Do I need a separate zoom tool for each one, and what happens if it asks for a chart that isn't there?**

One tool covers them all. The zoom tool in the Claude Cookbook zoom-tool notebook (Python) has an `image_index` parameter: 0 selects the first image and 1 the second, with 0 as the default. For an index outside the range, the tool returns a text block containing an error message:

```python
if not 0 <= image_index < len(originals):
    return [{"type": "text", "text": f"Error: image_index {image_index} is out of range"}]
```

`originals` is the list of full-resolution images that the tool crops from. With two charts loaded, a request for `image_index` 2 produces the text `Error: image_index 2 is out of range` as the tool result.